The `thread` field on a Claude API request sets up a message thread, so that every call following a conversation's first one sends only its new messages. A thread comes with constraints: it holds some request fields fixed, and certain features are not supported with it. It also caches nothing, and the model still reads the whole conversation, so a thread works on top of prompt caching and does not replace it. The field's shape should be looked up, never improvised.